Handling a client's bank feed from Claude involves tools named for each job. Categorizing and matching appear as `bank_feed_categorize` and `bank_feed_get_match_candidates`. Listing appears as `bank_feed_list_transactions` and `bank_feed_list_connections`. The set also contains `bank_feed_review`, `bank_feed_sync`, `bank_feed_run_read`, `bank_feed_check_posting_status` and `bank_feed_delete_excluded`. These bank feed tools ship with the Intuit Accountant Suite connector, which accounting and bookkeeping firms use on QuickBooks client books.